# Design note: giving one group extra plugin marketplaces in Claude Desktop

**Goal.** One group in a Claude Desktop deployment should keep the organization-wide plugin marketplaces and also get a few of its own. The change is made through the Admin API's `desktop_config` document.

**Where group policies live.** The document's `group_settings` object has an `entries` list of per-group permission policies. Every entry pairs a `group_id` with a `config`, and the list runs in rank order from the highest down, so an edit should not reorder entries by accident. A mistyped `group_id` raises no error: an ID matching no group is accepted and applies to nobody until such a group exists. The same behavior allows a policy to be written before its group is there.

**Replace or combine.** A `plugins.marketplaces` list in an entry's `config` overrides the organization-wide list for that group by default. To combine the two lists, the entry's optional `adds` field is set to `["plugins.marketplaces"]`.

**Applying it.** Starting from a fresh read saved as `desktop-config.json`, the first command strips the fields a write rejects. The second sets `adds` on the first entry, assumed here to be the group's and to hold its marketplace list already.

```bash
jq -e 'select(.version != null) | {config, status, group_settings, expected_version: .version}' \
  desktop-config.json > update.json
jq '.group_settings.entries[0].adds = ["plugins.marketplaces"]' update.json > update.tmp \
  && mv update.tmp update.json
curl -sS --fail-with-body -X POST https://api.anthropic.com/v1/organizations/desktop_config \
  -H "x-api-key: $ANTHROPIC_ADMIN_KEY" \
  -H "anthropic-version: 2023-06-01" \
  -H "content-type: application/json" \
  -d @update.json
```

**Confirming.** The response to a successful write is the stored document, so the entry can be inspected there. Posting a body with no edits creates no new version.